**Who's in charge of the MCP Governance Working Group right now, and is it a permanent job?**

The job is temporary. The charter of the Model Context Protocol (MCP) Governance Working Group names Sarah Novotny as Lead (Interim). Her organization is listed as Independent (contract Anthropic), and her GitHub handle is @sarahnovotny. Her interim term is capped at one year, counted from the date the charter was approved, and that approval date is the one recorded in the charter's Changelog. The group's sponsor is David Soria Parra, who is @dsp-ant on GitHub. Once the interim term ends, the Lead seat opens and the working group chooses a new Lead through its own selection process.